# Worked example: checking an MCP Events webhook signature

Webhook delivery in the Model Context Protocol (MCP) Events extension (SEP-3415, created 2026-10-05, status Final) is a profile of Standard Webhooks. Every delivery MUST carry four headers: `webhook-id`, `webhook-timestamp` (Unix seconds), `webhook-signature` and `X-MCP-Subscription-Id`. The last is the only MCP-specific header, which is why off-the-shelf Standard Webhooks verifiers work unmodified.

Suppose a receiver gets a POST during a secret rotation:

```
webhook-signature: v1,<sigA> v1,<sigB>
X-MCP-Subscription-Id: sub_a3f1c8e2b0d49f7e
```

It proceeds as in this pseudocode:

```
stored   = the secret held for sub_a3f1c8e2b0d49f7e
secret   = base64-decode(stored, after the "whsec_" prefix)
expected = "v1," + base64(HMAC-SHA256(secret,
             webhook-id + "." + webhook-timestamp + "." + body))
reject if webhook-timestamp is more than 5 minutes old
accept if expected matches any space-delimited signature
```

The subscription header lets the receiver pick the secret without parsing the body. The `webhook-id + "." + webhook-timestamp + "."` portion is UTF-8, and `body` is the raw request bytes exactly as received. Receivers MUST NOT hash a re-serialized JSON object in place of those bytes.

The 5-minute rejection is a SHOULD for receivers. Legitimate retries survive it because the server MUST produce a new timestamp and signature on each attempt.

Two signatures appear because the client sent a new `delivery.secret` on a refresh call, which the idempotent upsert stored in place of the old one. The server SHOULD sign with both old and new secrets for a short grace window, and one verifying signature is enough to accept the delivery. Servers never start a rotation themselves.